# How to save a Plugin Version's archive with curl

Anthropic's Plugins API lets a Claude Enterprise organization fetch the files of a Plugin, one version at a time. The API is not offered to Claude Platform (Claude Console) organizations or to organizations with HIPAA readiness enabled. The endpoint for this job is Download Plugin Version Archive, `GET /v1/organizations/plugins/{plugin_id}/versions/{version}/content`, which returns that version's `.zip` archive exactly as stored.

**1. Gather two IDs.** The `plugin_id` path parameter takes the ID of the Plugin, which starts with `plugin_`. The `version` path parameter takes the ID of the Plugin Version, which starts with `pluginver_`. The word `latest` does not work as a version on this endpoint, so you need the real ID.

**2. Send the request.** Put the IDs in `PLUGIN_ID` and `VERSION`, and put a key that the endpoint accepts (for example, an Admin API key with the `read:plugins` scope) in `ANTHROPIC_API_KEY`:

```bash
curl https://api.anthropic.com/v1/organizations/plugins/$PLUGIN_ID/versions/$VERSION/content \
    -H 'anthropic-version: 2026-10-21' \
    -H "Authorization: Bearer $ANTHROPIC_API_KEY"
```

This call omits the beta header `anthropic-beta: ce-plugins-2026-09-01`, which the endpoint accepts but does not require. Leaving it out makes `anthropic-version` mandatory, and the command sends it for that reason.

**3. Choose the file name yourself.** The response body is the archive itself, with `Content-Type: application/zip`. It arrives as an attachment whose filename comes from the Plugin's name, and that filename is not unique. Build the name from the two IDs in the request path instead, for instance by adding curl's output option `-o "$PLUGIN_ID-$VERSION.zip"` to the command.